Before digging deeply into a broken Zoom Meeting SDK integration on Android, a developer can first work through a short preflight checklist. That checklist is the Meeting SDK Android 5-Minute Preflight Runbook. It ships with the partner-built Zoom plugin for Claude, and its path in the anthropics/knowledge-work-plugins repository on GitHub is `partner-built/zoom-plugin/skills/meeting-sdk/android/RUNBOOK.md`.